**One more attempt without the credit token in Go and PHP**

A second copy of a fallback request, this time lacking the refusal's credit token, is expected in the Go and PHP Claude SDKs when a non-streaming retry that had a token gets a 400 error. The resend happens once, before an error is raised. Python, TypeScript, and Java make no such extra attempt and raise the retry's error. All of this describes the beta client-side refusal fallback middleware.